To shrink the monthly bill, the maker of a football-statistics agent switched on automatic removal of old match-data results from its Claude API conversations. Fewer tokens now sit in each request, yet spending has not dropped.

The feature in use is context editing, which clears old tool uses or thinking on the server. It manages the context window and should not be counted on for savings. Each clearing pass rewrites the cached conversation, so it works against prompt caching. In the run measured for Anthropic's platform docs, context editing cost more than it saved.

It still has a job when a season-long analysis would otherwise run out of room in the window. For that use, the developer sets a high trigger so that clears are rare, and removes content in a few large batches. If the window never fills, cost alone is no reason to keep it.